A real estate research product has two parts: a lookup widget built on the Messages API and a market report agent built on Claude Managed Agents. Both limit Claude to a few listing sites. While writing shared request code, the developer needs to decide which calls must opt in to a beta.

Limiting sites is done with web domain restrictions, the `allowed_domains` and `blocked_domains` lists for `web_search` and `web_fetch`. The feature has exactly one required beta header, `managed-agents-2026-04-01`, and it belongs to Managed Agents. A beta header gives access to features before they join the standard API.

The report agent's calls therefore carry `managed-agents-2026-04-01`, since the feature is in Beta through Managed Agents. The widget's Messages API requests need no beta header for domain restrictions, because the feature's status in that API is Available.